**Q: I saw "Tracy" in the Claude marketplace. What is it, and who makes it?**

Tracy AI Interviewer is Qode's AI interviewer, offered as a plugin in the Claude marketplace at claude.com/marketplace/plugins/tracy-at-qode. It sets up one-to-one interviews that Tracy, an AI, conducts over video and audio. Each interview is described as a natural two-way conversation between Tracy and a single participant. The listing sums up the workflow in three steps: the plugin suggests questions, invites participants after showing you a preview, and lets you read each participant's result. The page has an "Add to Claude" button for adding the plugin.